# State machine specification: an agent loop that uses Claude's web search tool

This specification describes how a client of the Claude Messages API moves between states after each response that involves web search. The response's `stop_reason` field selects the transition.

**State DONE, entered on `"end_turn"`.** The turn is complete. A finished direct search can report usage like `{"input_tokens": 6039, "output_tokens": 931, "server_tool_use": {"web_search_requests": 1}}`. The searched text is available as `input.query` on the `server_tool_use` block whose name is `web_search`. If a `web_search_tool_result` block has `[]` as its `content`, the client records a successful search with no matches; only a single error object in that field counts as a failed search.

**State PAUSED, entered on `"pause_turn"`.** The API has paused a long-running search turn. The transition out depends on the request:

1. Ordinarily, the client sends a new request containing the paused assistant message with nothing changed.
2. If the request enables Resumable Messages, a beta feature, the client continues with the resumption token of the paused response. A continuation that enables Resumable Messages without the token can be rejected with a 400 error.

**State AWAITING_CLIENT_TOOLS, entered on `"tool_use"`.** This state occurs when one group of parallel tool calls contains both web search and a client tool, meaning a tool that your application executes. The search has not run at this point. The client executes its own tools and returns their results, and the API performs the search during that next request.

PAUSED and AWAITING_CLIENT_TOOLS each lead to a new request, whose response is evaluated against the same three states.